The `safeguards_storage` field, inside a workspace's `inference_data_privacy` settings in the Admin API, can name the customer-owned bucket used for Sealed Safety Data. Updating it to `{"type": "internal"}` does more than detach the bucket: the workspace leaves Enterprise Frontier Safeguards (EFS, in beta). After the change takes effect, Anthropic-managed storage receives the workspace's new Sealed Safety Data. The exception is a workspace that returns to Legacy Zero Data Retention (Legacy ZDR).